**I want to log which feature tripped a HIPAA rejection on the Claude API. Does the response tell me?**

It does. When a HIPAA-enabled organization sends a request containing features that aren't eligible under HIPAA readiness, the `400` response names them after the colon in the message:

```json
{
  "type": "error",
  "error": {
    "type": "invalid_request_error",
    "message": "The requested features are not available for HIPAA-configured organizations: code_execution."
  }
}
```

Here the refused feature is `code_execution`. Remove whatever is named and retry.

Treat that log as incomplete, though. A successful request isn't proof that its features are covered, so this error can't be relied on to catch uncovered features. Check your signed Business Associate Agreement (BAA) before sending protected health information through a feature.